**Finding out which skills are available through the Claude API**

An application that needs to enumerate skills through the Claude API sends an HTTP GET request to the path `/v1/skills`. This operation is named List Skills, and Anthropic groups it with the beta endpoints of the Claude API reference. Results are split into pages, so a long list of skills can take several requests to read in full, each one continuing from a token in the previous response.